**Q: I have κ₄ = 3d − 1 from a Cantor set calculation. It should carry over to a Cantor set with m pieces, right?**

No. The math-olympiad plugin's verifier_patterns.md uses this very identity as its example of a scope error. According to that reference, "κ₄ = 3d − 1" was derived for 2-piece Cantor sets. For an m-piece set, the real formula involves additive energy and can differ by a constant factor, so a proof that applies the 2-piece identity there has an error.

The example illustrates Pattern 23, "Formula's scope never stated", which asks whether an identity was proved in general or only for a special case that the author silently generalized. Here the 2-piece assumption held where the identity was derived and no longer holds where it is used.